# An Annotated Report Header for a Claude API Cost Audit

A report produced by `/claude-api cost-optimize` opens with the three results of Step 0, which are settled before any lever moves: scope, quality bar, and baseline cost per task. This header comes from a hypothetical project.

```text
Scope:       services/intake/ (named in the request)
Platform:    Bedrock
Classes:     interactive intake; nightly digest
Quality bar: eval covers interactive intake only
Baseline:    ESTIMATE (from code and Console bill figure)
```

**Scope.** The developer named a directory, so the audit stops there. With no file or directory named, the line would list each place the project calls the Claude API, including request builders, agent loops and batch jobs.

**Platform.** This line exists because Claude features are not uniformly available. Code may target the first-party Anthropic API, Claude Platform on AWS, Claude Models on Google Cloud (Anthropic managed), Bedrock, Vertex or Foundry, and the answer decides which cost levers can be considered at all.

**Quality bar.** The word "only" matters. An eval's verdict extends to the traffic class it exercises and no further. Tradeoff levers, meaning budgets, effort, model choice and multi-model architectures, stay marked "needs an eval before applying" for the nightly digest even though the project has an eval.

**Baseline.** The developer declined to pay for a baseline run. The fallback is to derive the number from the code plus whatever bill figure can be read off the Console, label it an estimate, and proceed with the audit.